# One Handle, Two Directions: Talking to a Managed Agents Session from Rust

A Claude Managed Agents session is a run of a stored agent in an environment, and a client interacts with it through events. The Rust SDK exposes this as a beta API: the methods sit under `client.beta()` and add their beta header themselves. Among the cloud platform clients, only `platforms::aws` and `platforms::google_cloud` have them.

Reading and writing go through the same value. `client.beta().sessions().events()` returns a handle whose `stream` method opens the feed of events and whose `send` method posts new ones. A send names the session and passes a list of events, even when the list has one item.

Outgoing events come from constructors on `BetaManagedAgentsEventParams`. `user_message(text)` is a user turn, `user_tool_confirmation(id, decision)` answers a tool call that has paused, and `user_custom_tool_result(id, output)` hands back what a custom tool produced.

Order matters at the start. A stream carries only the events that follow its opening, so the client subscribes and then sends its first message.

```rust
use anthropic::types::beta::sessions::events::{
    BetaManagedAgentsEventParams as UserEvent,
    BetaManagedAgentsStreamSessionEvents as Event, EventSendParams,
};

let events = client.beta().sessions().events();
let mut stream = events.stream(&session.id).await?;
let first = UserEvent::user_message("List the files in the project");
events.send(EventSendParams::builder().session_id(&session.id).events([first]).build()).await?;

while let Some(event) = stream.try_next().await? {
    match event {
        Event::SessionStatusTerminated(_) => break,
        // arms for messages, tool calls, errors and idle events go here
        _ => {}
    }
}
```

Incoming events are variants of `BetaManagedAgentsStreamSessionEvents`. A complete loop handles `AgentMessage`, `AgentToolUse`, `AgentMcpToolUse`, `AgentCustomToolUse`, `UserToolConfirmation`, `UserCustomToolResult`, `SessionError`, `SessionStatusIdle` and `SessionStatusTerminated`. The final `_ => {}` arm absorbs every other variant.